Creating a beneficiary, retrieving the beneficiary schema and listing beneficiaries are three operations on an Airwallex account that have tool names available to Claude. In that order, the names are `create_beneficiary`, `get_beneficiary_schema` and `list_beneficiaries`. They come from the Airwallex plugin, whose page in the Claude marketplace on claude.com includes all three among its tools.